Large non-streaming requests are rejected by the SDK, and streaming is the way to ask for more output than such a request allows. The Python agent loop in the Claude Cookbook's multi-agent latency notebook does not stream: each lead or helper turn awaits one complete Messages API response from `client.messages.create`. For that reason it caps each response at 16,000 tokens by setting `max_tokens=16000`.